In the auto permission mode of the Claude Agent SDK for Python, some tool calls depend on a safety check, and if the CLI cannot reach the check, the default outcome is refusal. An application that would rather have a person make the decision can route those calls to its `can_use_tool` permission callback, where they arrive with `context.auto_mode_unchecked` equal to `True`. The setting that does this arrived in SDK version 0.2.194 under the name `ask_when_auto_mode_cannot_check`, and it has to be turned on explicitly because its default is off.